**Q: How do I check that the analyzer subagent in my Claude eval hill-climbing loop isn't hand-waving about its evidence?**

Require citations you can open. For every trace (the recorded transcript of one run of one case) that it cites, the analyzer quotes the relevant lines verbatim and appends the file path:

```
<vN>/traces/<case_id>_rep<k>.json
```

Here `<vN>` is the round's directory and `<k>` is the rep, or repeated run, number. If `report.html` was built by the full viewer, the analyzer also adds a deep link:

```
report.html#tab=transcript&ex=<case_id>&cmp=<vN>&rrep=<k>
```

That link opens the exact rep with one click, so you can compare the quote against the transcript.